**`memory_store_id` and `memory_version_id` in Redact a Memory Version**

`memory_store_id` and `memory_version_id` are the two path parameters of Redact a Memory Version, a beta endpoint of the Claude API on Amazon Bedrock. Both are strings. `memory_store_id` gives the ID of the memory store holding the version and has the form `memstore_...`. `memory_version_id` gives the ID of the version to redact, one entry in a memory's history, and has the form `memver_...`.

```
POST /anthropic/v1/memory_stores/{memory_store_id}/memory_versions/{memory_version_id}/redact
```